# Exercises: predict what the Linked billing refresh function does

The subject is `refresh_connection(connection_id, force=False)`, Anthropic's Python sample for renewing a Linked billing customer's OAuth access token under Claude Platform OAuth (beta). A hold is the stored `on_hold` flag that blocks resending a refresh token.

**1. The token has 900 seconds left, with no hold and no `force`.**
The function loads the tokens, finds no hold, sees more than 600 seconds remaining and returns the current token with its expiry. Nothing is sent.

**2. The same token, but `on_hold` is True.**
It raises `RefreshOnHoldError`. The hold is tested before the remaining time, and `force=True` would not change that.

**3. The token has 400 seconds left and the file named by `CLIENT_ASSERTION_FILE` is missing. Is a hold written?**
No. The client assertion, the JWT that authenticates your app, is read with `Path(os.environ["CLIENT_ASSERTION_FILE"]).read_text().strip()` while the request is built. The order is build, save the hold, POST, save new tokens, so the failure comes before the hold.

**4. Which fields does the JSON body carry?**
Five: `grant_type` (`"refresh_token"`), `refresh_token`, `client_id`, `client_assertion_type` (the JWT-bearer URN) and `client_assertion`.

**5. The answer arrives 3 seconds after the send. From which moment are expiries counted?**
From before the request:

```python
issued_at = int(time.time())
started = time.monotonic()
# after a 200 response
expires_at = issued_at + body["expires_in"]
refresh_expires_at = issued_at + body["refresh_token_expires_in"]
```

Both results are Unix seconds, one for the access token and one for the refresh token.

**6. What is `started` for?**
It plays no part in expiry. `time.monotonic() - started` is compared with the 4-second deadline that decides whether a second request may follow a lost one.